**Design note: timeouts and retries around `claude ultrareview`**

Our wrapper calls `claude ultrareview`, the Claude Code subcommand that runs the research preview cloud review from a script.

```bash
claude ultrareview 1234 --json --timeout 30 --post > bugs.json
```

**Output.** We pass `--json` to get the raw `bugs.json` payload in place of the formatted findings.

**Waiting.** The `--timeout <minutes>` flag caps how long the subcommand waits for the review. The default is 45 minutes, and we set 30.

**Status handling.** The wrapper distinguishes three codes:

| Code | Meaning |
| - | - |
| 0 | The review completed, whether or not it found anything |
| 1 | Launch failure, review stopped, cloud session error, timeout, or folder not trusted (including `n`, Enter, or Ctrl-C at the trust question) |
| 130 | Ctrl-C while launching, waiting for findings, or sending the `--post` comment |

**No automatic retry.** When the subcommand exits before the findings arrive, they never reach the terminal, yet the review may still be running in the cloud. A second invocation doesn't resume it. It starts a new review, which uses a free run or bills as usage credits, so a person decides whether to rerun.

**Posting.** With `--post` (Claude Code v2.1.227 or later, `github.com` pull requests only), the post begins right after the findings print, and the link goes to stderr. A failed, stopped or timed-out run posts nothing. A completed review can still end without a comment. In that case the reason is on stderr and the findings remain on stdout for manual posting, so the wrapper keeps both streams.